A backend developer at a logistics firm has built an MCP server that can report delayed shipments as they happen. He describes this in a README, but connecting clients have no machine-readable way to find out.

The place to announce it is the server's reply to `server/discover`. Under SEP-3415 (created 2026-10-05), the MCP Events extension, which lets clients subscribe to occurrences in an upstream system, is advertised in the capabilities that this call returns:

```jsonc
{
  "result": {
    "capabilities": {
      "extensions": {
        "io.modelcontextprotocol/events": {
          "listChanged": true
        }
      }
    }
  }
}
```

The key states that the server supports events, and `listChanged: true` adds that it sends `notifications/events/list_changed`. The extension is defined for protocol revision `2026-07-28` and later, since earlier revisions do not have `server/discover`.